**Q: My company is on Claude's Team plan. A friend on Pro says her MCP servers now pass skills to Claude automatically, so I assume ours do too since the feature launched for everyone?**

That assumption is mistaken as of the general availability announcement. Skills over MCP, the feature through which a connected MCP server gives Claude skills (instructions for doing a task well) alongside its tools, was off by default on Team and Enterprise plans at that point. Your organization can turn it on. Your friend's experience differs because Pro, Max, and Ultra plans have the feature on with no switch to set. According to the Claude changelog, the default changes on January 21, 2027, when the feature turns on for eligible Team and Enterprise members unless admins have kept it off beforehand.